**Am I right that with Fyxer in Claude I don't write the email myself, I just explain the gist?**

Yes, that matches how the Fyxer plugin's listing in the Claude marketplace describes it: "Describe what you want to say and get a reply drafted in your voice, ready to send." You supply the substance, such as accepting an invitation or asking to move a deadline, and you get back a draft reply written to sound like you. The listing calls the result a draft that is ready to send. Among the eight tools that the plugin provides, the one named for drafting is `draft_email`.